Enabling `eager_input_streaming: true` on a Claude API tool leaves the event types on the stream as they were. A handler still receives this sequence for the tool's input:

```
content_block_start -> input_json_delta × N -> content_block_stop
```

The differences lie in timing and validation. The first fragment arrives immediately, fragments are longer, and the validation guarantee of the default buffered mode changes, so the client has to be able to handle invalid JSON.